**Q: Our MCP Inspector is served over HTTPS through a proxy, and the browser console shows mixed-content errors whenever I open an MCP App. Can I just route the sandbox under the Inspector's own URL?**

Not under the same origin, because an address that shares the Inspector's origin is refused. Each one needs its own hostname or port.

The error appears because the MCP Inspector advertises the MCP Apps sandbox as `http://<bind host>:6275` by default, and an `https://` page blocks that. Behind TLS or a reverse proxy, tell it the public addresses:

```
MCP_SANDBOX_FULL_ADDRESS=https://inspector-sandbox.example.com/sandbox
MCP_APP_ORIGIN_FULL_ADDRESS=https://inspector-apps.example.com
```

The first variable covers the sandbox. The second applies to apps that declare `_meta.ui.domain`.